**I'd be contributing to k12-teacher-skills as part of my job, and my company might own what I write. My own CLA signature covers that, right?**

Not by itself. The contributing guide for Anthropic's GitHub repository anthropics/k12-teacher-skills handles this case separately. When two things are true, namely that you contribute on your employer's behalf and that your employer may have rights in the contribution, the employer should sign the Corporate CLA, which is the company counterpart of the Contributor License Agreement that individual contributors sign. To arrange it, write to opensource-cla@anthropic.com. This differs from the individual CLA, which you sign by replying to the CLA bot's comment on your first pull request.